An infrastructure-config checker saves worker results into one JSON file from ten threads, and entries go missing when two threads write at the same moment.

The `journaled(prompt, compute)` function in Claude's Python orchestration-mode example deals with this situation, since its fan-out of subagents writes from many threads. The function returns a saved result for a prompt or computes and persists one. Writes are guarded by a `threading.Lock`. While holding it, a thread reloads the journal file, adds its entry, writes a `.tmp` file, and swaps that in with `os.replace`, which is atomic on POSIX and Windows.

```python
_journal_lock = threading.Lock()

with _journal_lock:
    journal = _load_journal()
    journal[key] = result
    temp = f"{JOURNAL_PATH}.tmp"
    with open(temp, "w") as file:
        json.dump(journal, file)
    os.replace(temp, JOURNAL_PATH)
```

Here `key` is the prompt's SHA-256 hash. The `compute()` call happens before the lock is taken, so the lock covers only the write.